**Q: Checking my understanding of the Linear × Claude Managed Agents quickstart: if I edit the agent file and re-apply, my change goes out as a new version of the agent?**

That's right. The agent for this bridge, found in `managed-agents/linear` of anthropics/claude-quickstarts, is defined in `agents/linear-assistant.md`. After you edit that file, run the `ant` CLI's apply command bare, with no directory names:

```bash
ant apply --yes
```

This publishes the edit as a new agent version. The `--yes` flag skips the confirmation prompt, and the project's CLAUDE.md tells Claude to pass it because Claude has no terminal in which to answer that prompt. The same file lists this edit-and-apply step as the way to make agent-side extensions once the base bridge works.